A team lead at a game studio asks what an AI reviewer would actually hand her programmers when they submit a tangled change. Anthropic's case study on CodeRabbit lists five things that the code review platform uses Claude to deliver. Programmers get real-time code reviews with contextual feedback during development. Complex code changes come with clear summaries so that they can be understood at once. Impact assessments help teams grasp a change's architectural implications. Errors and bugs are detected early, with improvement suggestions. Finally, CodeRabbit provides unified quality assurance that combines linting, meaning automated checks for programming style and errors, with security tools. For the tangled change, the summary would explain what was altered, and the impact assessment would address what it means for the architecture.